Developers who want Claude Code to help with project management, database work, auth, storage, or Postgres best practices on Supabase have an official option. A single plugin ships Supabase skills together with MCP access for those tasks. It appears in the Claude plugin marketplace under the name Supabase, where it is described as the official Supabase plugin for Claude Code.